Sixty seconds of hanging or errors in a hooks folder can keep a self-hosted runner, or one of its sessions, from starting. That breaking behavior arrived in Claude Code 2.1.345 for runners configured with `--hooks-dir`. The same release also changed, as a second breaking item, who may edit a runner's base folder on macOS and Linux: another sandboxed session must either start inside it or allow it through user or managed settings. That folder is the runner's `--base-dir`.